Getting at an HTTP header on a Claude API response, for instance `anthropic-workspace-id` or `anthropic-organization-id`, takes middleware in the Ruby SDK and a raw-response accessor in all the others. Go developers use `option.WithResponseInto()`, and PHP developers use `->raw`. The accessor is `.withResponse()` in TypeScript, `.with_response()` in Rust, `.withRawResponse()` in Java, `WithRawResponse` in C#, and `with_raw_response` in Python.